Claude Code's notice `The response above may be incomplete.` does not appear when a server error, dropped connection or stall happens after Claude has finished the response. In that case Claude Code keeps the complete response and ends the turn normally. Before v2.1.222, it showed the notice when the connection dropped or stalled after the response finished, and it reported the turn as an error.